A freelance developer is setting up payments for a client who has just started with Cashfree. Before recommending a way to work with the account from Claude, he checks whether anything is offered for simulations or for a merchant's free trial credits.

The Cashfree connector for Claude has a tool named for each. Its listing on the Claude marketplace, at claude.com/marketplace/plugins/cashfree, includes these two entries:

- `fetch_simulation`
- `get_merchant_free_trial_credits`

The first name refers to fetching a simulation, and the second refers to getting a merchant's free trial credits. They appear in the same tool list as the order, refund, payment link, report and settlement tools, such as `create_order` and `download_report`. The listing describes the connector as built for both operational visibility and developer workflows. The developer can connect Claude with Cashfree by selecting "Add to Claude" on the listing page.